**api-documentation (Postman plugin)**

`api-documentation` is a component of the Postman plugin in the Claude plugin marketplace. The listing gives four situations for using it. The first is defining or improving an API contract. The second is generating documentation, either from a Postman collection or from an OpenAPI spec. The remaining two are publishing API docs and sharing a documentation link.